A board member of a community lender asks why the organization shouldn't simply license the credit models that big banks already use. Bulbul Gupta, CEO and President of Pacific Community Ventures (PCV), gave Anthropic her answer in June 2026. Community development financial institutions (CDFIs), she said, were intentionally created as an industry about 35 years earlier to meet low- and moderate-income entrepreneurs and communities that banks historically excluded or don't write small enough checks to reach. Bringing in a model based on what traditional finance considers successful "would disrupt the whole point of the existence of our field." PCV has instead spent the last few years figuring out how to train a financial model on its own inclusive lending data. Gupta described that model as "designed for us, by us, with us."